In the Pitch Agent plugin from Anthropic's anthropics/financial-services GitHub repository, the pitch-deck skill's formatting standards describe a five-step sizing workflow for charts and tables on PowerPoint slides:

1. Identify the dimensions of the target area.
2. Paste the chart or table.
3. Immediately resize it to fill the target area.
4. Verify that all text remains readable.
5. Adjust internal elements, such as legend position and axis labels, if needed.